Email Forwarding with Enhancement is the fourth common pattern in the action-creator skill of the email-agent demo in Anthropic's claude-agent-sdk-demos repository. The one-click action gets the email, runs an AI analysis with `context.callAgent`, and sends a forward. The subject is prefixed with the priority in brackets, and the body holds the analysis followed by the original email. Finally the original is labeled "FORWARDED".

```typescript
const email = await context.emailAPI.getEmailById(emailId);
const analysis = await context.callAgent({ /* analyze */ });
await context.sendEmail({
  to: "team@company.com",
  subject: `[${priority}] ${email.subject}`,
  body: `AI Analysis:\n${analysis}\n\nOriginal:\n${email.body}`
});
await context.addLabel(emailId, "FORWARDED");
```